**Q: I'm new to this. Which part of AI CRM by MakeBox helps with contacts, conversations and scheduling?**

That would be ai-crm-operator, which is included in the AI CRM by MakeBox plugin on the Claude marketplace. It assists with five areas in an authorized MakeBox CRM (customer relationship management) location: contacts, conversations, scheduling, opportunities and supported workflows. Two qualifiers in that description set its scope. The location has to be an authorized one, and the workflow help applies to supported workflows. For an explanation of unsupported operations, the same plugin includes another component, makebox-crm-api.